# Decision guide: adding an option to a helper in the Anthropic TypeScript SDK

These questions follow the client library design rules in the CLAUDE.md of anthropics/anthropic-sdk-typescript. A helper there means public code written by hand on top of the generated client.

**Do users need it?** If only the SDK uses a helper, constant or option, it stays private, even when exposing it would be convenient. Whatever users can reach without a private or internal name is public, documented or not, and each public name has to be supported from then on.

**Does something already do this?** If so, stop. There is one way to do each thing, and a second option or function that duplicates an existing one isn't added.

**Can it contradict another setting?** When two settings can conflict, look for one setting with more values that removes the contradictory state.

**Is it an on/off option?** Then it accepts both values, which lets a caller turn a client-level setting off for one request.

**Can the environment supply the value too?** The environment never overrides a value the caller set on purpose, unless the caller asks it to.

**Does it have a default?** State the default in the option's doc comment.

**Does it need another package?** Avoid a new runtime dependency unless it is absolutely necessary. An optional integration doesn't add its dependency for users who don't use it, and where the optional dependency can be missing at runtime, the code that needs it fails with an error naming the package to install.

**Has the name been reviewed?** An option name can't change after release, so the review has to happen before the helper ships.